An embroidery shop's order tool stores stitch patterns in a machine format that is not text. To let an agent check stitch counts, the developer has been encoding each pattern as a long string inside a `.txt` file, believing that only readable formats can be attached.

That wrapper can go. Claude Managed Agents (beta) places no format restriction on mounted files: an agent can work with any file type, and it handles binary files by processing them with appropriate tools. The pattern is uploaded as it is through the Files API, here in Python:

```python
file = client.files.upload(file=Path("rose_pattern.bin"))
print(f"File ID: {file.id}")
```

The developer then lists `file.id` in the session's `resources` array with a `mount_path` such as `/rose_pattern.bin`, and the agent gets a read-only copy at `/mnt/session/uploads/rose_pattern.bin`. Sessions on Amazon Bedrock get their files without the Files API.